**Q: I saved the Microsoft 365 card a few minutes ago and my colleague, who has had Claude Desktop open all morning, says nothing showed up. Did the save fail?**

Not necessarily, because what your colleague sees matches the normal timing. After an administrator saves the **Microsoft 365** card on the Claude for Government Config page, the connector reaches a member's Claude Desktop the next time the app starts or the next time that member signs in to Claude for Government. An app that has been running since before the save has done neither. Have your colleague restart Claude Desktop or sign in to Claude for Government again. Members then sign in to the connector individually with their own Microsoft account.